Kofi, a contract web developer, pastes the address and key that his client's administrator sent him, then starts Claude Code. It stops and asks whether to approve a key. Unsure whether this means that something went wrong, he hesitates.

Claude Code can show a one-time prompt to approve the key in `ANTHROPIC_API_KEY`. Kofi's client routes requests through an LLM gateway, a server that forwards them to a model provider, and the answer depends on what the key is. He approves it if it's the developer key for a gateway that reads the `x-api-key` header.

The administrator's message tells him which kind of gateway it is: `ANTHROPIC_API_KEY` is the variable for an `x-api-key` gateway, while a bearer-token gateway takes its credential in `ANTHROPIC_AUTH_TOKEN`. The message named `ANTHROPIC_API_KEY` and the key is the one he was issued, so Kofi approves it.